An open-source contributor has found a public dataset that the claims checks do not use yet. It arrives as a compressed archive, and he is unsure how to begin wiring it in.

Adding a reference source to the fraud-detection skill in Anthropic's `anthropics/healthcare` repository begins with picking a `kind`, which determines how the file is obtained and handled. REFERENCE-DATA.md lists five choices:

- `csv`: save the file as-is.
- `zip`: unzip, then ingest.
- `pdf`: convert to `policy/*.txt` via pdftotext.
- `cms-catalog`: resolve the download from data.json by dataset title.
- `mcd-coverage`: handle a zip inside a zip.

His plain archive calls for `zip`. A policy document in PDF form would take `pdf`, and a dataset listed in the data.cms.gov catalog would take `cms-catalog`. With the kind chosen, he moves on to appending a `SOURCES` entry in `fetch-reference.js`.